**Q: Minimum Claude Desktop version for Auto mode once the built-in check is gone?**

Version 19.9903.1 or later, on every device. Claude Code's built-in safety check, which reviews Auto mode actions when the model provider doesn't, ends on February 16, 2027, at 10 AM Pacific Time (18:00 UTC). Once it has ended, turns in Auto mode can fail on earlier versions of Claude Desktop on 3P, so finish the update before that date.

Order matters if you install Claude Code on SSH hosts yourself. In that case, update those hosts first, and then update Claude Desktop.